A logistics company's desktop engineer, Tomasz, wants staff computers to get their Claude settings from systems that his team runs, and he needs to know where those settings can live.

Configuration on the device fits his plan for Claude Desktop on third-party (3P). It gives him three homes for the configuration: an MDM (mobile device management) profile or registry policy, the local configuration file, or a bootstrap server that the device points to. The app reads the configuration at launch, or fetches it from his bootstrap server.

The MDM profile plays a different part depending on his choice. It can carry the full configuration, or it can carry the bootstrap keys when the configuration is on a bootstrap server. The alternative delivery model is the Enterprise Admin Console, where the settings live on claude.ai and Anthropic hosts them.